`data_residency` is the data residency configuration inside the `BetaWorkspace` object that the Claude API's beta Create Workspace endpoint (`POST /v1/organizations/workspaces`) returns. It has three fields. `allowed_inference_geos` lists the permitted inference geos as an array drawn from `"global"` and `"us"`, or is the string `"unrestricted"`, which allows all geos. `default_inference_geo` is `"global"` or `"us"` and applies when requests omit the parameter. `workspace_geo` is `"us"`, the geographic region for workspace data storage, and it is immutable after creation.

```json
{
  "allowed_inference_geos": "unrestricted",
  "default_inference_geo": "global",
  "workspace_geo": "us"
}
```